**Why do the EFS retained-data roles have two trust statements instead of one?**

Each covers a different STS action. The Terraform file for a customer-held S3 bucket with Enterprise Frontier Safeguards (EFS) creates five such roles: `anthropic-efs-<role_digest>-` (a 20-character digest specific to the bucket) followed by `ingest`, `read`, `maintenance`, `media-erasure` or `verify`.

The first statement allows `sts:AssumeRole` when four conditions hold together. The caller is in Anthropic's AWS organization (`aws:PrincipalOrgID`), matches `anthropic-storage-broker-*` in Anthropic's AWS account (`aws:PrincipalArn`), presents the bucket's `sts:ExternalId`, and sets an `sts:SourceIdentity` listed for that role, such as `anthropic-efs-purge` for `media-erasure`.

The second allows `sts:SetSourceIdentity`, which names the session's purpose. It carries the same conditions except the external ID.